**Enterprise Admin Console: where data goes**

The Enterprise Admin Console is the Anthropic-hosted way to configure Claude Desktop on third-party (3P), the Claude Desktop app set up for third-party inference. When an organization uses it, Anthropic stores the organization's user list and the settings that administrators save. Using the console doesn't reroute prompts, which still go only to the organization's inference provider. Conversations stay on the user's device.